**Hooks in Claude Code can only live in a settings.json file, can't they? I'd like to ship one along with a plugin or a subagent.**

Settings files are not the only option. Claude Code also reads hooks from three kinds of extension files, all of them shareable:

- **Plugin:** plugins package extensions to share across projects. Hooks go in the plugin's `hooks/hooks.json`, are bundled with the plugin, and apply when the plugin is enabled.
- **Skill:** skills give Claude additional instructions and executable commands. Hooks are defined in the skill file's frontmatter.
- **Subagent:** subagents run tasks in isolated contexts. Hooks are defined in the subagent file's frontmatter and apply while that subagent is running.

So both of your cases are covered: `hooks/hooks.json` for the plugin and frontmatter for the subagent.